**Text and time fields in Google Drive API v3 `q` searches**

`name` and `mimeType` support the operators `contains`, `=` and `!=` in the `q` search parameter of `files.list`. `fullText` supports only `contains`. The time fields `modifiedTime`, `createdTime` and `viewedByMeTime` accept `<=`, `<`, `=`, `!=`, `>` and `>=`. The google-drive-api skill's reference in anthropics/claude-tag-plugins gives examples of an exact-phrase search and a time comparison:

```
fullText contains '"exact phrase"'
modifiedTime > '2024-01-01T12:00:00'
```